Claude Opus 5 at `low` effort beat Claude Opus 4.8 at its default on Anthropic's SWE-bench Pro coding subset, and it did so for about 30% of Opus 4.8's cost per solved task. Effort is the Claude Platform setting that trades cost for intelligence on a request. The result shows that a newer model at low effort can outscore an older model at its default. Both were counted over the same 478 problems and priced as a customer is billed; the `low` figure comes from one run.